**Q: Does the Claude for Nonprofits plugin only do tasks like grant writing, or can it help Claude learn how our organization works?**

It does both. Besides supporting fundraising, marketing, hiring, and board work, the Claude for Nonprofits plugin helps nonprofit teams set up Claude with their organization's context and policies. The plugin is a set of skills and connectors built with about 30 nonprofits, and organizational setup is one of its stated jobs. The recommended way to begin is by asking Claude to map where your organization keeps its information, since the plugin's other skills build on that map.